Anthropic's "How to integrate APIs seamlessly" (October 27, 2025) recommends asking Claude Code to generate and run tests that verify an integration handles edge cases. Its examples are tests that reproduce a rate limit scenario, contract tests for schema validation, and tests of authentication refresh during long operations. After the tests pass, the article has Claude Code handle the release with this prompt:

```
> Commit these API changes and open a PR
```

The article says Claude Code then generates descriptive commit messages and a pull request (PR) description linking changes and test coverage.